The portfolio-monitoring skill in Anthropic's anthropics/financial-services repository sorts a portfolio company's variances from plan into three colours. Green means within 5% of plan. Yellow means 5-15% below plan and is flagged for discussion. Red means more than 15% below plan, or a risk of breaching a covenant, and calls for immediate attention.